Say a member asks Claude to use a connector's tool, you run this command within 2 minutes on the Docker Compose host, and nothing matches the call:

```bash
docker compose logs --since 2m mcp-proxy | grep "request completed"
```

The Claude Enterprise MCP tunnel isn't verified yet, and your task becomes finding where the request failed. The same holds when the proxy did log the call but the MCP server's response was something other than `200` or `202`. That response sits in the `status` field of the `request completed` line whose `request_host` is the connector's hostname.